**Q: I work on the same repo locally and in Claude Code cloud sessions. I need an extra CLI tool on the cloud machine, and I need `npm install` to happen. Should both go in the same place?**

Split them. The CLI tool belongs in a setup script, the Bash script attached to your cloud environment. Its job is to provision the VM itself with toolchains and CLI tools that aren't pre-installed, and it runs in cloud sessions only.

`npm install` is project setup that you want everywhere, so it fits a SessionStart hook, which runs after Claude Code launches in both local and cloud sessions. You define that hook in a settings file such as the repository's `.claude/settings.json`.